The Celayix plugin, which queries Celayix workforce management data from an LLM, holds the "Verified" developer tier in the Claude marketplace. That tier describes the developer behind a plugin: Verified plugins come from developers whose identity Anthropic has verified. The developer named on this plugin's listing is Celayix.